**Endpoints of the beta Sessions API**

The beta Sessions API on the Claude platform exposes six operations on Managed Agents sessions. They fall into three groups according to the path they use.

Two operations act on the collection path, `/v1/sessions`. A `POST` to that path creates a session, and a `GET` to it lists sessions. Neither request carries a session ID in its path.

Three operations act on one session, identified by the `session_id` segment in `/v1/sessions/{session_id}`. Here the HTTP method selects the action: `GET` retrieves the session, `POST` updates it, and `DELETE` deletes it. `POST` therefore has two meanings so far, creating a session when sent to the collection path and updating one when sent to a session's own path.

The sixth operation, Archive Session, has a path of its own, formed by adding `/archive` after the session ID. It is called with `POST` and is a different endpoint from Delete Session.

```
POST   /v1/sessions                         Create Session
GET    /v1/sessions                         List Sessions
GET    /v1/sessions/{session_id}            Get Session
POST   /v1/sessions/{session_id}            Update Session
DELETE /v1/sessions/{session_id}            Delete Session
POST   /v1/sessions/{session_id}/archive    Archive Session
```

The moment of creation also fixes where a session's agent definition comes from. The object `BetaManagedAgentsSessionAgent` is the resolved `agent` definition for a `session`, and it is a snapshot of the `agent` taken at the time the session was created.